`commonroom_list_action_logs` also serves for checking earlier runs in the Common Room plugin's contact-actions skill, published in Anthropic's knowledge-work-plugins repository. When a seller asks "did that go through" or "why did [contact] fail" about a run not started in the current conversation, the skill has Claude read the logs by `contactId`, by `mine`, or by `workflowId`. A workflow's ID is found by name with `commonroom_list_workflows`. Claude is to summarize the findings in the same results format used for new runs.